An admin of Claude Tag who wants Claude's Slack search confined to public channels where Claude has been added can apply that limit to a whole organization, to a workspace, or to a single channel. The control shipped with the Claude Code 2.1.283 release, dated September 25, 2026, as an admin setting labeled "Channels Claude can search".